A `web_search_tool_result` block in a streamed Claude Messages API response has two fields besides its type. Its `tool_use_id` equals the ID of the earlier `server_tool_use` block, which is the search call. Its `content` is an array of `web_search_result` items, each with `title`, `url`, `encrypted_content` and `page_age`, and `page_age` may be null. One item looks like this:

```json
{"type":"web_search_result","title":"Weather in New York City in May 2025 (New York) - detailed Weather Forecast for a month","url":"https://world-weather.info/forecast/usa/new_york/may-2025/","encrypted_content":"Ev0DCioIAxgCIiQ3NmU4ZmI4OC1k...","page_age":null}
```